A user researcher has a twelve-page findings document and a readout tomorrow morning. Her usual method is to open an empty presentation and move paragraphs over one slide at a time, trimming as she goes.

Claude can give her a head start through file creation, its ability to produce files such as presentations directly. It converts documents into slide format, organizes research into a presentation, or turns notes into a deck. She shares the findings document and asks, "Summarize this and turn it into a PowerPoint presentation." Naming PowerPoint matters, because without a file format Claude may make the deck as an artifact, which is edited in Claude and exported afterward.

Claude's deck is a starting point. She then edits it directly to format the slides, polish them and finalize the presentation.